**Five Workspace roles**

Five role values make up the complete Workspace role type in the beta Workspaces API on the Claude platform. The two developer roles are `"workspace_developer"` and `"workspace_restricted_developer"`. The remaining three are `"workspace_admin"`, `"workspace_billing"` and `"workspace_user"`. The type that includes all five of these strings, with the billing role among them, is named `BetaWorkspaceRole`.